# How to roll out Claude Desktop on Windows VDI

Claude Desktop is distributed to Windows through an MSIX package, and its enterprise deployment options include silent installation. (Macs take a different route: a mobile device management tool deploys the `.pkg` installer.) On virtual desktop infrastructure (VDI), the rollout consists of putting the app in the image and keeping each user's data.

1. **Add the package to the base image.** Using administrator rights, run the provisioning command given in the Help Center article "Deploy Claude Desktop for Windows". This places the MSIX package in the image.

2. **Persist the Windows profile.** If your virtual desktops are non-persistent, each user's Windows profile has to be persisted.

3. **Cover `%LOCALAPPDATA%`.** Roaming profiles exclude this location by default. If you rely on them, add a profile container or some other tool that persists it.

4. **Verify three folders.** Your tool must keep every one of these:

   ```text
   %LOCALAPPDATA%\Claude-Data
   %LOCALAPPDATA%\Claude-3p
   %LOCALAPPDATA%\Packages\Claude_pzs8sxrjxfjjc
   ```

   Teams that use FSLogix should check what it keeps before treating this step as done.

5. **Decide where Code tab sessions run.** The Code tab is Claude Code inside the desktop app. If you want its sessions on remote machines and not on the virtual desktops, turn off local sessions and distribute SSH connections.